The brand-voice-enforcement skill belongs to Brand Voice, a plugin for Claude Cowork built by Tribe AI. Its file sits in the partner-built folder of the anthropics/knowledge-work-plugins GitHub repository, at `partner-built/brand-voice/skills/brand-voice-enforcement/SKILL.md`. The skill takes brand guidelines that a user already has and applies them to sales and marketing content. It directs Claude to load those guidelines, apply voice constants (the fixed brand personality) and tone flexes (adjustments for context), validate the output, and explain the brand choices made.